**Waiting for a connection notice that never comes**

A freelance developer, Tomás, keeps the "send" button in his virtual fitness class app disabled until the app hears that messaging between participants is connected. He joins a test session with the Zoom Video SDK for Web, and the button stays grey.

The notice he is waiting for is the `command-channel-status` event. It fires when the connection status of the command channel, the SDK's path for custom messages within a session, changes, and it passes `true` when connected. According to the Zoom plugin's Video SDK Web command channel guide, when this event never fires, the cause is that `getCommandClient()` was not called. The channel has to be activated by an explicit call to `client.getCommandClient()` after join.

```javascript
await client.join(topic, jwt, userName);
const cmdClient = client.getCommandClient();
client.on('command-channel-status', (status) => {
    if (status) {
        // Safe to send commands now
    }
});
```

Tomás had only the listener, so he added the missing call after the join.